A QA lead marks a test-migration job green the moment the agent's background work reports that it is done. Later a teammate finds that several tests were never converted, although the status board showed success.

The board read too much into one value. In the beta Claude Managed Agents API, background work that a session's agent starts is a workflow run, and it closes with a `workflow_run.status_ended` event. When `result.type` is `completed`, the only thing established is that the run's plan, a program that the agent wrote, finished. The value does not say whether the work succeeded.

Her board should therefore show "finished" for `completed` and decide success through a separate check of the output, such as her own test count. The other two result types on this event, returned by `GET /v1/sessions/{session_id}/events`, are `error` and `stopped`.